"Make it cheap" or "make it fast" is enough to settle the model for a Claude API job such as ticket routing. Either word resolves to `claude-haiku-5-5`, Claude Haiku 5.5, as do "haiku," "haiku 5.5," "newest haiku" and "latest haiku." The result changes if the request says "haiku 4.5": that names the previous-generation model, whose ID is `claude-haiku-4-5`.